**True or false: reminding a quiet Claude agent**

On the Claude API, an application can nudge an agent that has made several tool calls in silence by adding a turn-scoped system message, a `system` entry with `"clear_at": "next_user_message"` that asks for an update. Five claims about this beta pattern follow.

**"The reminder makes agent runs noticeably more expensive."** Not in Anthropic's testing. On Claude Opus 5.5, cost did not move measurably, while long silent stretches appeared in about half the share of coding tasks that had them before.

**"If three reminders fail, a fourth and fifth can't hurt."** False. Text that keeps appearing after tool results can look like a prompt injection to Claude Sonnet 5.5. When the turn stays quiet, the application should give up after two or three.

**"Progress updates are generally available on at least one platform."** False. Thinking progress updates (`thinking-display-updates-2026-08-18`) are beta on the Claude API, Microsoft Foundry, Amazon Bedrock, Claude Platform on AWS, and both the Google-managed and Anthropic-managed versions of Claude Models on Google Cloud.

**"On Amazon Bedrock's bedrock-runtime, the beta travels in the request body."** True. The name `thinking-display-updates-2026-08-18` goes into the body's `anthropic_beta` array.

**"Without turn-scoped messages, nothing can be done about a silent agent."** False. Where `clear_at` messages aren't available, the system prompt can ask Claude to send regular updates during long turns.